**When should hand-written code stop using a Claude message thread for a chat entirely? And should it try again a few turns later?**

Two situations end threading for a conversation under the `message-threads-2026-08-12` beta on the Messages API. One is a `thread_unsupported_request` error, on either a create or a continue request. The other is `thread_not_found` on a continue that directly follows a replay, meaning the full conversation had just been re-sent in a new thread. In Python, the continue handler checks:

```python
if code == "thread_unsupported_request" or (code == "thread_not_found" and replayed):
    threaded = False
```

`code` is the error's `error_code`, and `replayed` is true when the last reply came from a replay. Don't try again later: `threaded` is never reset for that conversation. The failed turn is re-sent immediately without `thread`, and every later turn goes the same way.